Why did routing MCP traffic by tool name require so much machinery? Aiko, a site reliability engineer, asked this after finding that her load balancer had to decrypt each connection and read the full message just to learn which tool a client was calling.

That friction is what motivated SEP-2243, a Model Context Protocol (MCP) proposal created 2026-02-04. At that time, MCP over HTTP kept all routing information inside the JSON-RPC payload. A load balancer had to terminate TLS and parse the entire JSON body to find details such as the region or the tool name, and proxies and gateways could not make routing decisions without deep packet inspection. SEP-2243 answers this for the Streamable HTTP transport by mirroring fields into headers such as `Mcp-Method` and `Mcp-Name`, so standard infrastructure can use existing mechanisms. The SEP is a Final historical record; the current MCP specification is authoritative.